**Q: We watch extension-related settings through the Claude Compliance API. Can I handle the browser extension and the desktop extension changes with the same parsing code?**

Their values have different shapes, so handle them separately. Both are entries in the `updates` array of a `ClaudeOrganizationSettingsUpdated` activity returned by `GET /v1/compliance/activities`. The `browser_extension_settings` update records a change to the organization's browser extension setting, and its `current_value` and `previous_value` are maps (key-value objects whose values have no declared type) or null. The `is_desktop_extension_allowlist_enabled` update records a change to the desktop extension allowlist setting, and its two values are booleans or null. Branch on the entry's `type` first, then read a map for the browser extension entry and a boolean for the desktop allowlist entry.